Pairing, allowlists, and policy for the Discord channel in Claude Code are all managed from one place. The plugin that supplies this channel, listed in the Claude plugin marketplace as Discord, is a messaging bridge that ships with access control built in, and its marketplace listing directs users to a single command for those three areas, `/discord:access`.